**Opus 5.6 → Fable 5.2: how much of our testing has to be redone?**

Less than you might fear. Claude Opus 5.6 shares its prices, rate limits, and default effort with Claude Opus 5.5, so most of the Opus 5.5 migration steps apply, with `claude-opus-5-6` as the ID you replace by `claude-fable-5-2`.

Code that already passes the prefix check (the check for edits to earlier turns) on Opus 5.6 needs no retest, because Claude Fable 5.2 checks for the same edits. If you name `claude-opus-5-5` as a fallback model, swap it for one of Fable 5.2's permitted fallback targets. Also plan for two other differences: Fable 5.2 can't read Opus 5.6 thinking blocks, and its structured outputs schema limits are lower.